`zoomSdk.connect()` is the Zoom Apps SDK call that links a Zoom App's main client instance with its meeting instance so that they can exchange messages. The Zoom plugin's zoom-apps-sdk skill, in Anthropic's knowledge-work-plugins repository, states that both instances must call it independently. A call from only one of the two does not meet that requirement.

```javascript
// Both instances must call connect()
await zoomSdk.connect();
```